**Q: I set a Claude scheduled task to re-read a brand folder on my laptop every Monday morning. I can shut the laptop down and it'll still read the files, yes?**

No. For a scheduled task to use a folder on your computer, the computer has to be on and awake, and the Claude desktop app has to be open, so that Claude can access the folder. This applies to a Claude Cowork task such as a weekly re-sync of an /on-brand skill from a local folder like Brand / System-Source. If the task runs Mondays at 9am, make sure the laptop is powered on, not asleep, and running the desktop app at that time.